**My agent needs a different tool set halfway through a long conversation with Claude. I see two beta names. Which one do I send?**

The feature is mid-conversation tool changes, and the choice depends on how you specify the change and where you run.

- `mid-conversation-tool-changes-2026-07-01` covers changes by reference.
- `inline-tools-2026-09-15` covers changes by value or by reference, on the Claude API, Claude Platform on AWS, Claude Models on Google Cloud (Anthropic managed) and Microsoft Foundry.

Tool changes are in beta on the Claude API, Claude Platform on AWS, Amazon Bedrock, Vertex AI and Foundry. On Bedrock, the docs say they don't work through the InvokeModel API. Supported models match those for mid-conversation system messages, such as Claude Opus 5.5 and Claude Sonnet 5.5, but not Claude Sonnet 5.